Plain written instructions for an agent, such as "Compile yesterday's orders into report.md.", can reach each new session as part of a deployment's initial user message. With the Anthropic Terraform provider, the sentence is wrapped in an object: an outer `text` attribute marks the block as text, and an inner `text` string holds the words. The schema of the `anthropic_beta_deployment` resource lists this block as `initial_events.user_message.content.text`.

```terraform
content = [
  { text = { text = "Compile yesterday's orders into report.md." } },
]
```